**Q: Default hosting choice for Claude on Microsoft Foundry? Nothing exotic, just a normal app.**

Pick "Hosted on Azure", the option recommended for most workloads. It runs inference as an Anthropic-operated service on Azure infrastructure, and it supports both deployment types that Foundry offers for Claude: Global Standard and US Data Zone Standard. The limitation is model coverage. Only some Opus, Sonnet and Haiku models are available when hosted on Azure, so confirm that the model you plan to use is among them before you configure the deployment. Claude Opus 5.6, for instance, is not: it is available only under the other option, "Hosted on Anthropic".